Before placing a customer's OAuth access token in an agent's sandbox, compare its expiry with the current time: a token with 30 seconds or fewer left shouldn't be written. This rule applies to Linked billing in the Claude Platform OAuth beta. A token that passes is saved as JSON, together with its expiry and a type marker. The destination is a file named after the profile, inside the config directory's `credentials` folder, that is `<config_dir>/credentials/<profile>.json`:

```python
credentials_dir = config_dir / "credentials"
path = credentials_dir / f"{profile}.json"
body = {"type": "oauth_token", "access_token": token, "expires_at": expires_at}
```